**Q: I'm the admin and my key has the right scope, so why do I get a 403 when I try to roll back a plugin that one of our engineers owns?**

Ownership is the obstacle, and admin credentials don't change it. The Update Plugin endpoint of the Claude Enterprise Plugins API, `POST /v1/organizations/plugins/{plugin_id}`, changes the served version only for Plugins that the organization owns. A member-owned Plugin can't be updated there, and the attempt returns HTTP 403. The Plugin object has an `owner` field; for an organization-owned Plugin it looks like this:

```json
"owner": {
  "type": "organization"
}
```